**Can I try Claude Desktop with our own cloud provider before involving the device-management team?**

*I'd like to test it on my laptop first. Would that work be wasted later?*

Use single-machine setup. It configures Claude Desktop on third-party (3P), the standard app running in third-party inference mode, on one device directly inside the app. It fits an evaluation, a pilot, or an organization that doesn't use MDM (mobile device management).

The work carries over. After the configuration works on your machine, roll it out to the fleet with the delivery model your organization chose: the Enterprise Admin Console, an MDM profile, or a bootstrap server. On the MDM path, you can export the configuration you tested as the profile that you deploy.